Square's plugin listing in the Claude marketplace says that users can handle point-of-sale operations, generate financial reports, and manage business operations. All three are described as happening through Claude's natural language interface, meaning that the user asks in ordinary words. The listing states the aim of working this way as "streamlined commerce management," a phrase that is its own description of the Square plugin.